**The request behind a `claude_chat_deleted` response**

This JSON means that a Claude Enterprise chat, every message in it, and its attached files were erased with no way to undo it:

```json
{"id": "claude_chat_01H5CWunD7RpVJ5bHa8RCkja", "type": "claude_chat_deleted"}
```

It is the answer to the following cURL command, sent with a Compliance Access Key that holds the `delete:compliance_user_data` scope:

```bash
curl --fail-with-body -sS -X DELETE \
  "https://api.anthropic.com/v1/compliance/apps/chats/claude_chat_01H5CWunD7RpVJ5bHa8RCkja" \
  -H "x-api-key: $ANTHROPIC_COMPLIANCE_ACCESS_KEY" \
  -H "anthropic-version: 2026-10-21"
```

Anyone running it needs explicit authorization first. The endpoint is the Compliance API's Delete chat.